**Essential telemetry is on in our Enterprise Admin Console setup, yet Anthropic support has no crash reports from us. Why?**

Your data terms may explain it. In Claude Desktop 20.3155.0 or later on third-party (3P), a console-configured app holds these reports on the device until a user signs in and Anthropic tells it your terms. It deletes them and sends none if your organization:

- is HIPAA-ready
- has zero data retention or non-default retention for data Anthropic stores (the console's on-device periods for chats, tasks, and Code sessions don't count)
- manages its own encryption keys, or is approved to add them
- stores data outside the US

One report can still leave: a failed start before the app first reads the terms. For help, send application logs from affected devices yourself.